The client assertion file holds the JWT that a Sign in with Claude app (Claude Platform, beta) uses to authenticate to `auth.claude.com`. You point to the file by setting the `CLIENT_ASSERTION_FILE` environment variable to its path. The file rotates, so the Python example opens it again every time the assertion is requested:

```python
import os
from pathlib import Path


def client_assertion() -> str:
    return Path(os.environ["CLIENT_ASSERTION_FILE"]).read_text().strip()
```